A routing service that takes the first block of every response and parses it as a destination can break after moving from Claude Haiku 4.5 to Claude Haiku 5.5. The request may contain no thinking settings at all, but adaptive thinking is the default on Claude Haiku 5.5, so the response can open with a `thinking` block, or several. The remedy is to stop selecting by position and instead pick content blocks according to their `type` field.